**Why some coordinates line up and others do not**

Bounding boxes from the Claude API can land correctly on small images and appear shifted on large ones. A small image passes through at its own size, which leaves nothing to convert. A large one is shrunk before the model processes it, so the returned positions belong to the shrunken copy and must be mapped back. The dividing line is the called model's pair of size limits, one on the long edge and one on visual tokens, the unit of image cost. Claude 4.7 and later models have higher limits than other Claude models.